An organization that syncs its Claude Tag settings for Slack from a repository may want to prevent hand edits between runs while its sync keeps working. One mode does both: it stops most manual changes, including people switching Claude on themselves, and it lets requests to the beta Claude Tag API (Claude Enterprise only) go through. Ask an organization owner to turn on read-only mode.